**Q: Before calling the Claude API to download a skill's zip, I want to check `skill_id` with a regex and store it in a fixed-width database column. Skill IDs always have the same shape, right?**

That assumption isn't safe. For the beta Download Skill Version Content endpoint (`GET /v1/skills/{skill_id}/versions/{version}/content`), `skill_id` is a string that uniquely identifies the skill, and Anthropic warns that both the format and the length of these IDs may change over time. A strict pattern or a tight column width could start rejecting valid IDs after such a change. Keep the ID as a string, store it without assuming a length, and pass it into the path as it is.